**Where should Claude Managed Agents definitions live?**

*We like having infrastructure in git. Our Go service uses Claude Managed Agents, and I'm wondering whether agent and environment setup has to be written in Go, or whether there's a tidier way to split things up.*

It does not have to be Go, and your instinct matches the recommended practice. Define both agents and environments as version-controlled files, then sync them with the `ant apply` CLI command.

That gives two clear owners. The CLI handles the control plane, meaning the creation and updating of agents and environments. Your application handles the data plane, meaning the sessions that it starts with the stored agent ID. In the Anthropic Go SDK, those sessions come from `client.Beta.Sessions.New`. In-code creation through `client.Beta.Agents.New` remains available for when programmatic provisioning is a must.